**Set-wide defaults and per-tool exceptions**

Configuring the agent toolset of a Managed Agents agent in Terraform happens at two levels: one default that covers every tool in the set, and a list of overrides for individual tools. The first is `default_config` and the second is `configs`. Neither has to be supplied. They are the two attributes of `tools.agent_toolset_20260401` in Anthropic's `anthropic_beta_agent` resource.

```terraform
# Neither attribute set
tools = [{ agent_toolset_20260401 = {} }]

# One per-tool override
tools = [{ agent_toolset_20260401 = { configs = [{ edit = { enabled = true } }] } }]
```